`result.custom_id` and `result.result.type` appear on every result from the Claude API's Message Batches API in the Anthropic Python SDK. The first identifies which original request in the batch the result belongs to. The second is the outcome: `"succeeded"`, `"errored"`, `"canceled"` or `"expired"`. Results are read by iterating over `client.messages.batches.results`, with `message_batch` being the object returned at creation.

```python
import anthropic

client = anthropic.Anthropic()

for result in client.messages.batches.results(message_batch.id):
    print(result.custom_id, result.result.type)
```